**`organization_uuid` and `control` on attestation activities**

`organization_uuid` and `control` are the Activity Feed fields used to join an attestation activity to a response from the Compliance API's Security posture endpoint. `organization_uuid` holds the same value as the response's `organization_id`. The activity also has its own `organization_id`, which carries the `org_` prefix and is the wrong field for this join. `control` holds the same identifier as `controls[].id`, with one exception: an activity that names `mdm_cowork_required_organization` is counted toward `mdm_chat_required_organization`.